**After the assessment: the report and the next command**

Once a legacy system has been assessed with the code-modernization plugin, the user is pointed to `/code-modernization:modernize-map $system` as the following step, `$system` being the system's name. Just before that, the HTML report `analysis/$system/REPORT.html` is brought up to date:

```
python3 "${CLAUDE_PLUGIN_ROOT}/scripts/build_report.py" $system
```

A failed run or an absent `python3` does not stop anything and earns only a one-line mention, since the report is a convenience. These actions make up the final step of the modernize-assess command.